# XML Tags in Prompts for Claude

A prompt sent to Claude from an app on Claude Platform is often made of several parts, such as the developer's instructions and a document that Claude is meant to read. XML tags are labels written in angle brackets, for example `<new_policy>`, and their job is to show Claude what each part is.

**Why labels matter.** Consider an online shop that asks Claude for a two-sentence help center summary of its new returns policy and includes the old policy as background. If the two policies are pasted one after the other, Claude sees one text that accepts returns within 30 days and another that accepts them within 45 days, with nothing to mark which is current. Claude can't tell which is new, and it might summarize both to be safe. Customers reading the help center would then find two different deadlines for returning an item. Placing the earlier text in `<old_policy>` tags and the current text in `<new_policy>` tags tells Claude which policy is new, so it can summarize the right one.

**How tags are written.** Every tag has a partner. The opening tag stands before the part it labels, and the closing tag follows that part and carries a slash before the name:

```text
<new_policy>
Returns are accepted within 45 days. Opened electronics can't be
returned. Refunds go to the original payment method.
</new_policy>
```

From the two tags together, Claude learns where this part begins and where it ends.

**The rule to remember.** Each part of the prompt goes inside its own XML tag, and the tag is named for the content it holds.